A product designer is drafting the consent screen for a travel agency's MCP server. It looks identical for every app, including those that only send the user back to an address on their own computer, and she wonders whether those deserve different treatment.

They do. Model Context Protocol proposal SEP-991 (created 2025-07-07, Final, preserved as a historical record, with the current specification authoritative) says servers SHOULD display additional warnings for localhost-only clients. The proposal covers Client ID Metadata Documents, JSON client descriptions hosted at the HTTPS URL used as `client_id`. An attacker can reuse a real client's URL and localhost port, so the name on screen may be correct while the requester is not.

Her extra warning is not a complete fix, and fully mitigating this impersonation is outside the proposal's scope. Switching to Dynamic Client Registration (DCR) would not help, since both carry the same risks in a localhost redirect scenario.